For code that an AI has written, the Claude marketplace lists a connector that starts from the running application: it runs the app and tests it in a real browser. That connector is Qlane, which presents itself with the tagline "AI writes your code. Qlane runs the app and tests it."